# Reading the pattern: three failures that share one error message

When the Claude API denies an assertion in Workload Identity Federation (the exchange of an identity provider's JWT for a short-lived Anthropic token), the response is always `401` `authentication_error` with the text `Authentication failed`. The body is opaque on purpose and never names the failed check. Very different problems therefore look identical in application logs, although their timing often differs.

| Pattern over time | Likely cause | What resolves it |
| --- | --- | --- |
| A JWT is accepted once and refused when sent again | Replay of an assertion that carries `jti` | A newly minted assertion for every exchange |
| Failures begin at a key rotation and stop within about a minute | Anthropic's cached JWKS lacked the new key | The cache refresh |
| Failures begin at a key rotation and persist, with `jwks.type` set to `inline` | Registered keys are outdated | Updating the issuer configuration with the new JWKS |

The first row follows from a single-use rule: an assertion with a `jti` claim can be exchanged only once. Retry loops trigger it, and so do refreshes that reread a token that has not rotated. Such attempts are recorded with the reason `jti_reused`.

The second row applies to issuers in `discovery` or `explicit_url` mode, where Anthropic fetches and caches the JWKS, the issuer's public key set. If the issuer starts signing with a key as soon as it publishes it, signature errors can last up to 1 minute.

Timing is only a hint. The recorded answer is on the authentication history page of the Claude Console, at https://platform.claude.com/keys/workload-identity?tab=history. Go there first: recent attempts show which issuer and rule Anthropic evaluated, which JWT claims it inspected, and which validation step failed.